**What one Claude Academy progress record contains**

Who enrolled, in which course, how far they got and when: a single record from the Claude API answers each of these. The member is in `actor`, the course in `course_id` and `course_title`, and progress in `status`. Times appear in `created_at`, `updated_at` and `badge_issued_at`, while `id` identifies the record. Its `type` of `"academy_enrollment"` marks it as an Academy Enrollment. These come from `GET /v1/organizations/academy/enrollments`, which takes a `read:academy` Admin API key and serves Claude Enterprise organizations only, not Claude Platform (Claude Console) organizations or ones with HIPAA readiness enabled.